An engineer with an idea for a property-listing assistant dreads filling in a long questionnaire before building anything. The founder interview in Anthropic's launch-your-agent skill, which turns answers into a Claude Managed Agents configuration, has eight question clusters, but they are run iteratively and never as a form.

It opens light: a couple of warm sentences, 2–3 archetype examples, then the first question, Q1, with no boundaries block and no process talk. A founder telling their story usually answers 2–4 clusters at once, so the skill tells Claude to ask only what is still open. When the possible answers can be listed, such as which sources or what schedule time, Claude is to use AskUserQuestion with concrete options. Open-ended questions are kept to one per turn, and caveats come up briefly, in context, when they matter.